**Q: Our Claude Code plugin is one small folder in a giant monorepo. I've been told we must split it into its own repo, or everyone downloads the entire monorepo on install. True?**

Not necessarily. With a `git-subdir` plugin source in your `marketplace.json`, Claude Code installs only the subdirectory named in `path`, and the plugin can install without downloading most of the repository's other files. That saving has two conditions: the URL is `https` or SSH, and the git host supports partial clones.

```json
{
  "name": "formatter",
  "source": {
    "source": "git-subdir",
    "url": "https://github.com/your-org/monorepo.git",
    "path": "tools/formatter"
  }
}
```

Confirm that your host supports partial clones before counting on the smaller download.